**What exactly is the "Production Lens" people mention from the Claude Academy creative course?**

The Production Lens is a way to analyze creative work, taught in the Claude Academy course AI Fluency for Creative Work. It has two components. The first is Production Constraints, the baseline costs of making creative work, which the course divides into Time, Effort and Resources. The second is Technological Complexity, which describes how technology acts on those constraints. Used together, the two parts let you ask what a piece of work costs to make and then what a given tool does to those costs. The lesson introduces the lens in a 12-minute video and follows it with an exercise, the Production Lens Audit, in which you apply it to one real project and one AI tool.